**Q: Windsor.ai for Social Media handles my paid ad campaigns too, right? I assumed one Windsor.ai connector covers everything.**

No, Windsor.ai for Social Media doesn't cover paid ads. This connector in the Claude marketplace connects only your social sources, and its listing gives the reason: the limit is there "so tools stay on task." Its scope is organic social content on Instagram, Facebook, TikTok, YouTube, LinkedIn, Threads and Google Business Profile. For paid advertising, the listing points to two alternatives, and you add either of them: Windsor.ai for Paid Media, or the main Windsor.ai connector.